A bike shop's repair-quote agent, written in Python, looks up parts one by one. The owner wants mechanics to see what each lookup turned up and what happens next. Progress updates, Claude's short notes between tool calls, supply this on the Messages API. The display setting is in beta, so the call is `client.beta.messages.create`, with `display` set to `"updates"` inside `thinking` and the beta listed in `betas`. The system prompt asks for a note before each call. Claude Opus 5.5 can still skip one or write a short remark as a text block, so handle both.

```python
client = anthropic.Anthropic()

response = client.beta.messages.create(
    model="claude-opus-5-5",
    max_tokens=16000,
    thinking={"type": "adaptive", "display": "updates"},
    betas=["thinking-display-updates-2026-08-18"],
    system="Before each tool call, say what you found and what comes next.",
    tools=[
        {
            "name": "find_part",
            "description": "Look up a bicycle part.",
            "input_schema": {
                "type": "object",
                "properties": {"part": {"type": "string"}},
                "required": ["part"],
            },
        }
    ],
    messages=[{"role": "user", "content": "Quote a drivetrain replacement."}],
)
```